**Q: I assumed API events like `fs.read` only come from third-party mods, so I planned to deny them across the board in my Claude Code mod. Is that safe?**

No, that assumption is wrong. A mod is a plugin that hooks Claude Code events, and most mods API methods double as events. Some of those events also fire for Claude Code's own actions, and calls made by built-in mods fire them as well. A blanket `{ deny: reason }` could therefore refuse work you never meant to touch.

Read `next.origin` inside the hook before you refuse anything. For an action by Claude Code itself, `next.origin.plugin` is `engine` and `next.origin.tier` is `core`. In JavaScript:

```js
// inside the hook
if (next.origin.plugin === 'engine' && next.origin.tier === 'core') {
  return next(e)
}
```

That check identifies Claude Code's own actions, so consider built-in mods' calls separately.